The single agent loop kit (anthropics/single-agent-loop-kit) is meant for moving a router or orchestrator with specialist subagents toward one agent loop, and its README says that someone with no subagents yet does not need it. The advice for that case is to start with one loop, read `reference_loop/loop.py`, and add tools and skills as testing shows they are needed. That file is a small single agent loop provided to read and copy from.